`include_inherited` changes what a missing group means in the workspace list response of Claude Platform's Rate Limits API. At its default of `false`, only overrides are listed, so an absent group has no workspace override and inherits the organization-level limit. With `true`, inherited values appear, and a group is absent only if it doesn't apply to the workspace or the organization has no limit for it. The organization endpoint also shows inherited values. In the Python SDK:

```python
client = anthropic.Anthropic()

rate_limits = client.organization.workspaces.rate_limits.list(
    "wrkspc_01JwQvzr7rXLA5AGx3HKfFUJ",
    include_inherited=True,
)
```